Amara, a product analyst turned notebook author, has a long middle stretch of code that runs fine but reads as one undivided block. She wants to know how the body of the notebook should be arranged.

The cookbook-audit skill in the anthropics/claude-cookbooks repository, which audits Anthropic Cookbook notebooks, makes main content a required part organized by logical steps or phases. Each step has clear section headers, explanatory text before code blocks saying what is about to be done, the code examples, explanatory text after code blocks saying what was learned, and expected outputs where relevant. Understanding callouts, which cover why the approach works, when to use it and its limitations, are optional.

Amara divides her code into three phases, gives each a header, writes text before and after every block, shows expected outputs, and adds one callout on limitations.